`settings.json` is a second place where Claude Code accepts its enterprise network variables, alongside shell exports. The variables in question are the ones that configure a proxy, the Certificate Authority (CA) certificates to trust, and the client certificate for mutual TLS authentication. This route comes with a caveat: setting them in `settings.json` has limits in cloud sessions and in Desktop sessions.